**Extending Claude Code: mods, hooks and plugins in version 2.1.337**

Claude Code 2.1.337, dated December 4, 2026, gave new material to people who extend the product through mods, hooks and plugins.

Authors of mods, which run their own code and can show a pane of interface elements, received the longest list. A mod's pane gained `overflowY="scroll"`. The `ui.key` API gained unbound chords. A running `Progress` element gained a spinner, and file paths in a mod's Markdown became clickable. The release also introduced picture cards: in the terminal, a `Button` could hold `Box` and `Image` elements and behave as one control. An author who wants a person to press a picture and its surrounding layout as a single item would therefore nest those elements inside the `Button`.

Hook authors received one more piece of information about MCP servers. The server details passed to hooks gained `built_in`, which Claude Desktop sets on its own servers. A hook can read it to recognize those servers. The author should keep in mind that some of them run commands or control the computer.

Hooks also figured in an improvement to plugin loading. When a SessionStart hook installed a plugin, or when someone ran `claude plugin install` in a different terminal, an open session became able to load the plugin without `/reload-plugins`. An author working with two terminals could install in one and continue in the session that was already running in the other.